**Q: My teammate and I want to share one running copy of the Claude Agent SDK Simple Chat App. Will our chats be kept apart, each behind our own login?**

No. The Simple Chat App demo in `anthropics/claude-agent-sdk-demos` has no user authentication or authorization, so anyone can access any chat. Nothing checks who a user is, and nothing limits which chats that user may open. Your teammate could see your conversations, and you could see theirs.

The app is an example for demonstration purposes. For production use, add both pieces: authentication to establish who the user is, and authorization to decide which chats that user can access.